**`name`, `description`, `input_schema`: one pinned tool**

These three fields make up a single item in the pinned `tools` array of an `mcp_toolset`, the entry that configures a Model Context Protocol (MCP) server for the Messages API's MCP connector. `name` is the tool's name as the server lists it, without the server name. `description` and `input_schema` complete the entry. Pinning is in beta and needs `mcp-client-2026-09-15` or `mcp-client-2026-11-21`.

```json
{
  "name": "echo",
  "description": "Returns the text it receives.",
  "input_schema": {
    "type": "object",
    "properties": { "text": { "type": "string" } },
    "required": ["text"]
  }
}
```